Players of a text adventure written in C# watch Claude's narration unfold piece by piece. After switching the call so that he could inspect HTTP details, the game's author was left holding a response object with no obvious way to loop over the incoming pieces, and he began sketching a parser of his own.

The Anthropic C# SDK already handles that step. `WithRawResponse` is the prefix that exposes headers, status code and raw body. When it precedes the streaming method `Messages.CreateStreaming`, calling `response.Enumerate()` deserializes the response to an `IAsyncEnumerable`, which `await foreach` consumes item by item.

```csharp
using System;
using Anthropic;
using Anthropic.Models.Messages;

AnthropicClient client = new();

MessageCreateParams parameters = new()
{
    MaxTokens = 1024,
    Messages = [new UserMessageParam { Content = "Describe the cave entrance." }],
    Model = Model.ClaudeOpus5_6,
};

var response = await client.WithRawResponse.Messages.CreateStreaming(parameters);
await foreach (var item in response.Enumerate())
{
    Console.WriteLine(item);
}
```

For non-streaming raw responses, the counterpart is `await response.Deserialize()`.